Seeing which tabs are open, adding one and removing one are separate operations in the browser toolset of the Claude Messages API. An inventory of every open tab with its title, URL and tab_id comes from `list_tabs`. A fresh, empty tab, with its tab_id handed back, comes from `new_tab`. Shutting the tab that matches a given `tab_id` is done with `close_tab`.

```
name: "list_tabs"   input: BrowserListTabsInput
name: "new_tab"     input: BrowserNewTabInput
name: "close_tab"   input: BrowserCloseTabInput
```